A facilities coordinator at a research lab files equipment requests in RT (Request Tracker), and her tickets carry more than a subject line. Each one has extra fields that her team defined, people assigned to roles of the team's own making, connections to related tickets, and dates. A tool that skipped those parts would leave her finishing every ticket by hand.

The RT (Request Tracker) plugin for Claude, an MCP server that connects Claude to a live RT instance via the REST2 API, covers these parts. When creating and updating tickets, it supports custom fields, custom roles, links, and date fields. Custom fields and custom roles correspond to her team's own fields and roles, and links to the connections between tickets. The tools `create_ticket` and `update_ticket` in its tool list match those two actions.